A project lead has to estimate how long a full integration with Zoom's to-do feature will take, and she wants a rough count of how many calls her team would need to wrap.

The Tasks inventory in the partner-built Zoom plugin, part of Anthropic's knowledge-work-plugins repository, gives the size of the Zoom Tasks API as 14 endpoint operations spread over 8 path templates and grouped under 4 tags. An operation is one method on one path, so several operations can share a single path template, which is why there are more operations than paths. The tags divide the work this way: Assignee has 3 operations, Collaborator has 3, Comment has 3, and Tasks has 5. The Tasks tag is the largest because it covers listing, creating, reading, updating and deleting tasks.